Four things stop being available to a developer in Claude Code while signed in to their organization: Remote Control, cloud sessions, voice mode, and the connectors from their claude.ai account. This applies to the organization sign-in that admins turn on through the Enterprise Admin Console, part of the beta for Claude Code that Anthropic's changelog described on November 20, 2026.